**Q: A subagent in Claude Managed Agents is stuck on `requires_action`. What exactly happens to its outstanding tool calls if I interrupt it?**

They get closed as errors. In Claude Managed Agents (beta), when a `user.interrupt` event targets a subagent's thread that is blocked on `requires_action`, every pending tool call receives an error tool result with this text: "Tool execution was interrupted before completion. Please retry."

The interrupt also re-emits `session.thread_status_idle`, the event meaning the thread's agent is awaiting input, this time with `stop_reason: end_turn`. That happens directly, and the model isn't sampled. One caveat applies to sessions with dynamic workflows: don't rely on an interrupt to close the pending tool calls of a workflow run's thread.